Hooking an assistant up to live inventory would take a ski equipment shop's developer weeks, and he isn't yet sure that the design suits him. He wants to click around as a shopper and as a store operator before connecting anything real.

Claude for commerce, the open-source blueprint for a shopping agent and a merchant agent on Claude, ships four runnable vertical examples: retail, travel, telecom, and entertainment. Every one of them has both sides, a customer storefront and a merchant portal, and all run over fictional data. He can explore the two experiences without using the shop's own records.

The examples and their setup instructions are in the GitHub repository at github.com/anthropics/commerce-agents. They belong to a reference implementation to fork and adapt, which is neither a supported product nor a hosted service.